Marcus in finance operations wants to see roughly what each engineering team spends on Claude Code, and the gateway administrator, Elif, has been estimating it in a spreadsheet. She also has a developer asking which filter reacted to a request.

Two audit events of the Claude apps gateway help here. Audit events are single-line JSON records that the gateway writes to stderr. `spend.metered` records a request's tokens and estimated cost, provided that spend is logged by group with the `admin.billing_group_tag` setting. Elif needs that setting in `gateway.yaml`, and Marcus should treat the cost as an estimate.

For the developer's question, `guardrail.trace` records which filter fired. It leaves out the matched text, so Elif can name the filter from the log but can't read the words that triggered it there.